**Can effort vary from turn to turn without thinking?**

Not on Claude models that restrict effort when thinking is turned off with the `"disabled"` or `"between_tools"` type. A conversation in that state has to keep one level, and even a move between otherwise permitted values, such as `high` to `low`, fails. The Claude API returns status 400 with a message containing `effort cannot change when thinking is disabled on this model`, prefixed by the position of the message that introduced the different `output_config.effort` value.